Zoom authorization codes expire in 5 minutes, as stated by the zoom-oauth skill in the partner-built Zoom plugin (anthropics/knowledge-work-plugins). An authorization code is what an app trades for a token. Because of the short lifetime, the skill tells developers to exchange the code for a token immediately and not to cache authorization codes. Its token lifecycle page includes a part on authorization code expiration.